Looking up job positions and benchmarking locations is covered by two tools available to Claude through Ravio: `find_job_positions` and `find_benchmarking_locations`. Both belong to the Ravio MCP, which Ravio lists in the Claude marketplace as a connection between Claude and its compensation benchmark data. Anyone using these tools needs a paid Ravio plan and an Admin, HR, Market Analyst, or Recruiter role, as for the Ravio MCP as a whole.